Ines runs product marketing at a small software company, and her team already uses LaunchNotes. She spends much of her day in an AI assistant and wants to know whether she can work with LaunchNotes from there instead of treating the two as separate tools.

The LaunchNotes plugin answers that question. It is listed in the Claude plugin marketplace at claude.com/marketplace/plugins/launchnotes, and its listing describes its purpose with the words "Bring LaunchNotes into your AI assistant". The listing carries the label "Anthropic verified", which Ines can see at the top of the entry. It also includes a "View source" link for the plugin source, so a colleague on her engineering team can look at what the plugin contains before the team adopts it.